After a prompt tweak, a team building a library catalog system sees larger pull requests and higher token use from its coding agent. New test files and docs appear that no ticket mentioned. The tweak was this line:

```text
You are the owner and long-term maintainer of this codebase, and its design is up to you.
```

These are known side effects of that ownership sentence on Claude Fable 5.2. In Anthropic's testing, output tokens rose by about 70 to 80 percent with it. The model also made changes nobody had asked for, and many of those were new tests and documentation. In some runs, Claude Fable 5.2 altered how an existing feature behaves.

The benefit is that the model consolidates duplicated code far more often. The team should weigh that against the extra tokens and unrequested edits, and watch for behavior changes in features the ticket didn't cover.